**The `type` field of a FHIR Bundle**

`type` is the field that tells the two Bundle operations apart. A request carries `"resourceType": "Bundle"` along with a `type` of either `"transaction"` or `"batch"`. The server's reply is also a Bundle: `"transaction-response"` when a transaction succeeds, and `"batch-response"` for a batch. These four values appear in the bundle reference of the `fhir-developer` skill in Anthropic's Claude for Healthcare plugin.

```json
{"resourceType": "Bundle", "type": "transaction"}
{"resourceType": "Bundle", "type": "transaction-response"}
{"resourceType": "Bundle", "type": "batch"}
{"resourceType": "Bundle", "type": "batch-response"}
```